**Getting one complete reply per subagent turn**

A subagent, one worker in a parallel fan-out, needs a whole response on each turn and must record it before acting on it. In Anthropic's Python orchestration-mode example for the Claude API, the request is streamed, the completed message is collected, and its content blocks are appended under the `assistant` role. `BASH_TOOL` and `REPORT_TOOL` define the bash and `report_findings` tools, `EFFORT` is `"xhigh"`, and the timeout is 600 seconds. The SDK pieces are `client.messages.stream` and `stream.get_final_message()`.

```python
with client.messages.stream(model=model, max_tokens=64000, system=subagent_system,
                            output_config={"effort": EFFORT},
                            tools=[BASH_TOOL, REPORT_TOOL], messages=messages,
                            timeout=REQUEST_TIMEOUT_SECONDS) as stream:
    response = stream.get_final_message()
messages.append({"role": "assistant", "content": response.content})
```